An ID such as `sthr_011CZkZVWa6oJjw1rgXZpnBt` identifies a thread, and one such as `sesn_011CZkZAtmR3yMPDzynEDxu7` identifies the Managed Agents session that contains it. A JSON object carrying both, marked `"type": "session_thread"` and `"status": "idle"`, with `null` in `archived_at`, `parent_thread_id` and `workflow_run_id`, is the example response of Get Session Thread, a beta endpoint of the Claude API.